**New to the Anthropic Go SDK. Why can't I assign a plain string or number to some request fields, and how would I send an optional zero?**

Those fields are optional, and most optional primitives in the SDK's request structs have the wrapper type `param.Opt[T]`, tagged `omitzero`. You fill them through a constructor: `anthropic.String(string)` for text, `anthropic.Int(int64)` for integers. A tool's description is one such field:

```go
tool := anthropic.ToolParam{
	Name:        "get_coordinates",
	Description: anthropic.String("Returns latitude and longitude for a place."),
}
```

An untouched `param.Opt[T]` stays out of the request. A zero is transmitted only when you set it on purpose, so writing `anthropic.Int(0)` puts a `0` in the request, while skipping the field sends nothing for it.